Claude for Google Workspace (beta) is installed for an individual from the Google Workspace Marketplace. Open the Claude listing, click "Install," pick the Google account used for Docs, Sheets, and Slides, and click "Continue." Review the permissions, click "Allow," then reload any files that were already open. Claude then shows up under the Extensions menu in all three apps. A single install is enough, since there are no separate extensions for Docs, Sheets, and Slides. The Google account must be allowed to install Marketplace apps.